# Worked example: exporting a Create with Claude plugin for the directory

Priya used **Create with Claude** in claude.ai to build a meeting-notes plugin, a package of skills, commands, and connectors saved to her account. She now wants it in Anthropic's plugin directory, so she needs its files on her computer, checked and ready for GitHub.

**The request.** She reopens the conversation where Claude made the plugin and asks for it in these words:

> as a plugin folder I can push to GitHub for the directory

Claude produces a zip, and she downloads it.

**The inventory.** She looks for four items in the zip:

- `.claude-plugin/plugin.json`, the plugin's manifest
- the `skills/` folder
- `README.md`
- `LICENSE`

All four are present, so she continues.

**The manifest review.** After unzipping, Priya opens `plugin.json` next to Anthropic's documentation on writing a plugin manifest and compares the two. She is watching for two things. The exported file may contain fields that the manifest doesn't use, and Claude leaves placeholders for details that she has to supply, such as her name. She fills in her name, checks each field against the documented manifest, and reads through the README.

**The local check.** Priya has Claude Code installed, so she runs this command on the unzipped folder:

```
claude plugin validate
```

This check applies only if Claude Code is on the machine. The manifest comparison is part of the process whether or not it is installed.

With the folder reviewed, she is ready to push it to a public GitHub repository and submit it.